**Workload Identity Federation, interactive OAuth and auth profiles (TypeScript SDK)**

Workload Identity Federation, interactive OAuth and auth profiles are three authentication features of the Anthropic TypeScript SDK client. All of them were added in version 0.93.0 on 2026-05-04. The next release, 0.94.0, came out one day later, on 2026-05-05, and allowed the client to target a workspace for the OIDC (OpenID Connect) federation token exchange.